The outcome of running a tool can take several shapes in the Python Agent SDK: a plain string, a `list[dict[str, Any]]`, or nothing at all. That value is the `content` field of `ToolResultBlock`, the dataclass for tool execution results. Alongside it are `tool_use_id: str` and `is_error: bool | None`. Because `content` and `is_error` both default to `None`, handling code should allow for either being unset.

```python
if isinstance(block, ToolResultBlock) and block.is_error:
    print(block.tool_use_id, block.content)
```